**Design note: a "What we know about you" page backed by agent memory**

*Goal.* Shoppers should be able to see what our assistant remembers about them. The assistant runs on Claude Managed Agents with one memory store per customer. A memory store is a container of text files mounted into the agent's environment; it is in public beta, and the API may change before general availability.

*Why the API is enough.* Each file the agent writes to its mount is a regular memory document that our application can read, edit or delete through the API. That access supports the customer-facing page, and it also supports two related jobs: syncing memories into our own database, and letting a human reviewer correct something the agent got wrong.

*Reading the data.* With the Python SDK, the backend lists the customer's store, keeps entries whose `type` is `"memory"`, and takes `path` and `content` from each:

```python
page = client.beta.memory_stores.memories.list(store.id, view="full")
documents = {
    memory.path: memory.content
    for memory in page.data
    if memory.type == "memory"
}
```

*Constraint on rendering.* Claude can choose filenames and structure on its own. In the Claude Cookbook example of April 24, 2026, which defaults to `claude-sonnet-4-6`, the agent produced a Markdown file, typically named something like `/preferences.md`, organized by topic under Sizes, Style, Budget, Materials, Favorite Brands and Other Notes. Because that name is typical rather than fixed by our code, the page displays every document in the listing under its own path instead of looking up one hard-coded filename or heading.